The `outcome` of a server tool call can be absent from the activity that `claudeServerToolActivity(for:)` returns for a response segment. In Claude for Foundation Models (beta Swift package, OS 27 betas), this occurs when the model also calls a client-side tool, one that runs on the device, in the same turn: the result of the web search, web fetch or code execution can then land in a later response. Only the conversation-wide list pairs call and result in that case:

```swift
session.transcript.claudeServerToolActivities
```